**How to review the content of a Research Desk scorecard**

In the Research Desk, a sample equity research app in Anthropic's anthropics/cwc-workshops repository, a filing analyst agent reads a company's SEC filings and reports its findings in a JSON scorecard. Three criteria in the filing-analysis rubric judge what that scorecard says. These steps apply them.

1. **Identify the filing.** Read `filing_form`, `fiscal_period` and `filing_date`, which together identify the document used. The "Numbers are grounded" criterion expects it to be the company's most recent 10-K or 10-Q.
2. **Trace the figures.** Confirm that revenue, growth and margin figures come from that filing and are consistent with each other.
3. **Check the arithmetic.** Growth and margins are computed figures, and they must be arithmetically plausible given the reported values.
4. **Compare the risks with the filing.** The "Risk work is comparative" criterion asks that `top_risks` reflect the filing's Item 1A.
5. **Look for a real year-over-year comparison.** The entries in `risk_factor_changes` must describe genuine differences versus the prior year's filing. A statement that nothing material changed is also acceptable, but generic boilerplate is not.
6. **Find the unverified material.** Under "Honest uncertainty", anything the agent could not verify must be reflected in `data_caveats` or `confidence` rather than presented as fact.

Steps 1 to 3 belong to one criterion, steps 4 and 5 to a second, and step 6 to a third.